A developer at an insurer is studying how a healthcare review workflow is organized before adapting it. The instructions are spread over several reference files, and he wonders whether Claude is meant to open all of them as soon as a review starts.

It is not. The SKILL.md of the `prior-auth-review-skill` in Anthropic's anthropics/healthcare repository puts this line in its architecture outline:

```
ONLY REVIEW THE SUBSKILL FILES WHEN THEY ARE NEEDED, DONT PRE-READ THE WHOLE SKILL ON BOOTUP
```

The instruction tells Claude to read each subskill file at the point where that stage runs. The skill has two stages, and each names its own file: Subskill 1, Intake & Assessment, follows `references/01-intake-assessment.md`, and Subskill 2, Decision & Notification, follows `references/02-decision-notification.md`.